"Building your first workflow with Cowork" is a recurring webinar from Anthropic's Customer Success Team. It is offered on multiple dates rather than as a one-time event. The session is a step-by-step guide to launching a first workflow with Cowork, and its featured speakers are Amelia Pedone and Shannon McNeil, both of Customer Success at Anthropic.